`anthropic[mcp]` is the install target that adds the `mcp` extra to the Anthropic Python SDK. The extra includes the client-side MCP helpers, which convert between Model Context Protocol (MCP) types and Claude API types for an MCP client connection that your own code manages. It requires Python 3.10 or later.

```bash
pip install "anthropic[mcp]"
```